**Q: We put our own strict proxy between a self-hosted Claude Managed Agents server and the Claude API, and now every single model call fails. What should I check?**

See whether the proxy rejects `metadata.user_id`. The server puts this field (the label `cma-server`, unless you set another identifier) in the request body on calls to the Claude API, Microsoft Foundry, and gateways that accept the same requests as the Claude API. On such calls, your proxy or gateway has to accept the field. Rejecting it makes all model calls fail, so update the proxy's validation to let it through. Note also that when a gateway or proxy forwards a call to another provider, `metadata.user_id` can travel along with it.